**The "Analyze test failures" example command**

"Analyze test failures" is the pipeline pattern example in `advanced-workflows.md`, from the command-development skill of Anthropic's plugin-dev plugin for Claude Code. After reading test output, it categorizes failures as flaky tests, consistent failures, and new versus existing ones. It ranks them by impact, frequency and effort. For each failure it produces a root cause hypothesis, a suggested fix approach and an estimated effort. It ends with an offer:

```markdown
Would you like me to:
1. Fix highest priority failure
2. Generate detailed fix plans for all
3. Create GitHub issues for each
```